**Q:** Hi! I've used the advisor tool on the Messages API and I'm now moving to Claude Managed Agents. I can't find where the `caching` option goes in the agent's advisor config. What am I missing?

**A:** Nothing is missing. In Managed Agents (beta), advisor-side prompt caching is automatic and there is nothing to configure. The advisor, a model that the session's primary thread consults mid-turn, is declared as the `advisor` member of the agent's `multiagent` block, and it has exactly two fields, `type` and `model`:

```json
{"type": "enabled", "model": "claude-opus-5-6"}
```

This is one of the ways the Managed Agents surface differs from the Messages API server tool (`advisor_20260301`): the member has no `caching` field, and no `max_uses` or `max_tokens` field either.